A per-user override in the Spend Limits API is a limit set for one Claude Enterprise member. Once it is deleted, the member returns to whatever they would inherit from the hierarchy, which is their group, seat-tier, or organization default. There is one case to watch: with no default at any of those levels, the member becomes unlimited. The delete request needs an Enterprise Admin API key with `write:spend_limits`.

```
DELETE /v1/organizations/spend_limits/{spend_limit_id}
```